**Briefing for quality managers: the ncr-writeup skill**

**What it is.** ncr-writeup is one of the skills in Claude for Manufacturing, an Anthropic plugin in the anthropics/claude-plugins-official GitHub repository. It treats the nonconformance report (NCR) as the formal record that something missed its requirement, raised by the person who found it. That person may be an operator, an inspector, or someone who received a customer's complaint by email.

**What the report contains.** It gives the finding and its measurement, the violated requirement with document and locator, the number of parts that are actually suspect with the reason a narrower scope was rejected, and the physical position of each part across all five locations.

**What it looks like.** The plant's or the customer's controlled template is used, never the house style. The plant's template is captured during `onboarding`, and the `## Plant context` block supplies the template location, sites, standards and vocabulary. Where the plant's word is "traveler," that word appears in the NCR.

**What happens alongside the writeup.** Claude is instructed to search earlier NCRs and CAPAs (corrective and preventive actions) in the Microsoft 365 quality document library while writing, and to report whether the previous fix held. When parts turn out to be at a customer, an escape notification is drafted automatically against its contractual clock.

**What stays with people.** The skill maintains the site's Quality Register of open NCRs, with rows keyed `<site>_<ncr_ref>`. The user decides when an NCR closes, and on that instruction the row is set closed and the register is republished.